Site managers at a landscaping firm have their hands full, so they use voice mode to ask Claude about planting schedules. The developer of the firm's request checker wants to declare spoken sessions fully covered, with the same helpful refusal text that typed chats get.

Neither claim holds. Inference hooks, the Claude Enterprise feature that asks the firm's AI security server for allow or deny verdicts, does send voice-mode prompts and tool calls to the endpoint, but a small share of tool calls isn't sent. For that reason Inference hooks shouldn't be the only control for voice.

Denials also look different. When the endpoint denies a request in voice mode, the voice call usually ends with a general error message, and the deny reason isn't shown. The developer tells managers that a call ending this way may have been a denial.